**Code review: quote-first change to a Python extraction pipeline**

The change under review edits a Claude extraction prompt so that it says when `null` is the right answer and asks for a supporting quote in `<source>` tags ahead of the JSON. The author attached one eval run and reported only the column for cases with missing information.

**Comment 1: the parser will break.** The patch leaves this line untouched:

```python
answer = json.loads(text)
```

Because the response now opens with a quote, or with `<source>none</source>` when no supporting sentence exists, the text as a whole is not valid JSON and `json.loads` fails. Keep only what comes after the closing tag:

```python
answer = json.loads(text.split("</source>")[-1])
```

**Comment 2: the approach has precedent.** In Claude Academy's Introduction to Evals demo of August 2026, the same two edits took Claude Haiku 4.5 from 84% to 100% on a 50-case report-extraction eval for the fictional consultancy Meridian, past a required 90%. Reports with no risk section went from 50% to 100%. Newer models will give different results, so our own eval decides.

**Comment 3: show every column, before and after.** A fix for one kind of case can break another kind. Please post both runs in full, count the unsupported answers, and confirm that no previously correct answer became wrong.

**Comment 4: one run is not enough.** A model can answer an identical case differently between runs. In the Meridian demo, three Claude Haiku 4.5 failures on `schedule_status` passed on the rerun although that field's line was never edited. Run each setup two or more times before trusting its score.